About, in the Claude Desktop app's menu, shows the version; the number before the first dot is the one to read. For Claude for Government users, that number matters because version 4 or later has the newer home screen with one message box. Check for Updates, also in the app's menu, is how to get that newer screen. If you can't update this way, ask your IT administrator to update the app.